# How to run scan-plugins with your own policy prompt

The scan-plugins GitHub Action in anthropics/claude-plugins-community bundles a prompt, `policy/prompt.md`, that is intentionally minimal. It cites the public Software Directory Policy and Acceptable Use Policy and asks for a pass/fail verdict, and it enumerates no specific detection heuristics. These steps replace it with a fuller prompt.

1. **Write the detailed prompt in a private location.** The action's README advises this so that detection logic and regression fixtures are not published alongside the deployed scanner.
2. **Design around the output shape.** It is defined in `policy/schema.json`. The review answer holds that schema's five required fields only, so whatever a private prompt asks for beyond them goes into `violations`.
3. **Sync the prompt to a repo-local file** and take it from a trusted ref, never from the change under review.
4. **Provide Anthropic API auth.** No bot is needed. Use an `ANTHROPIC_API_KEY` secret, or use Workload Identity Federation inputs (`anthropic-federation-rule-id` and the related ones), which trade the job's GitHub OIDC token for a short-lived access token with no static key.
5. **Pass the file through the `policy-prompt` input:**

```yaml
      - uses: anthropics/claude-plugins-community/.github/actions/scan-plugins@<PINNED-SHA>
        with:
          anthropic-api-key: ${{ secrets.ANTHROPIC_API_KEY }}
          policy-prompt: .github/policy/prompt.md   # repo-local, synced from private source
```

In a repository where neither form of auth is set yet, the AI review skips gracefully, and the prompt is not applied. That behavior lets the same workflow be added everywhere while auth is rolled out incrementally.